`permission_policy` is the field that holds a memory tool's permission policy in Claude Managed Agents on Amazon Bedrock. Its value is one of three policy types:

- `BetaManagedAgentsAlwaysAllowPolicy`
- `BetaManagedAgentsAlwaysAskPolicy`
- `BetaManagedAgentsAutoPolicy`

The field appears on `BetaManagedAgentsMemoryToolConfig`, a tool's configuration with every default filled in. It also appears on the override object `BetaManagedAgentsMemoryToolConfigParams`, where it is optional and can be null.